Thirty to sixty minutes is the time set aside for Data Collection, the opening stage of a 5-phase process for writing an equity research earnings update. Anyone looking for the detailed search procedures and verification steps of that stage will find them in `references/workflow.md`. The process and the file belong to earnings-analysis, a skill in Anthropic's GitHub repository anthropics/financial-services.